A ski resort's engineer has the configs and certificates ready for linking a lift-status server to claude.ai, and is about to paste the last secret into a text editor and save it somewhere beside the containers.

The secret is the connect token of the MCP tunnel in Claude Enterprise, which the tunnel client uses to authenticate with Anthropic. On Docker Compose it belongs in `data/connect-token`, with mode `0400` and owner and group `65532`. Run this from the deployment directory in bash or zsh, before starting the stack:

```bash
(
  sudo -v && printf 'Connect token: ' && read -rs TOKEN; echo
  [ -n "$TOKEN" ] && printf %s "$TOKEN" |
    sudo install -m 0400 -o 65532 -g 65532 /dev/stdin data/connect-token &&
    sudo ls -l data/connect-token
)
```

The listing should show the current time and a size above zero. When it does, start the stack:

```bash
docker compose up -d
```